Mei-Ling manages Claude for a regional museum and used to begin each visit to the admin area on its Home page. After the layout changed, she opened the headings one after another (Organization, Spend, People, Products, Library) looking for it, and found it in none of them.

Home is not filed inside a section. In the new Organization settings menu on Claude Team and Enterprise plans, Home sits above the sections, so Mei-Ling should look higher in the menu than the first heading. That placement holds only if an organization has Home. A friend who administers Claude elsewhere may see no such entry, because not every organization has the page. For organizations that do have it, Home is also where notifications and requests appear.